Coding agents put power into every engineer's hands, and Miguel Rios Berrios used that comparison to describe what his company can offer compliance staff: an out-of-the-box solution that reaches every compliance person. Rios Berrios is the CTO of Parcha, and he was speaking about its open-source intelligence research product. He said Parcha "literally would not have built" that product without the Claude Agent SDK.